**I'm new to this and trying to follow where the chart comes from. When the spreadsheet analyst in the assistant-ui quickstart draws revenue by month, which side actually makes the picture?**

The browser makes it. `show_chart` is the one custom, client-executed tool in the assistant-ui × Claude Managed Agents quickstart, and Managed Agents doesn't run it. When the analyst calls the tool, the session parks on the call and waits. The tool's card draws an inline SVG chart in the chat from the input that the agent supplied. The app's session controller, which handles replay, the live stream and sending for each session, then answers with a `user.custom_tool_result` event saying "Rendered to the user in the chat." Once that result arrives, the agent continues its work.